**Writing `/etc/claude-desktop/managed-settings.json` by hand. Do the keys need a wrapper such as `"settings": { ... }`?**

No wrapper. When you write the Linux managed file for Claude Desktop on third-party (3P) yourself, put each key at the top level, named exactly as in the configuration reference, with no enclosing object and no nesting of keys:

```json
{
  "inferenceProvider": "gateway",
  "inferenceGatewayBaseUrl": "https://gateway.example.com",
  "inferenceGatewayApiKey": "sk-example",
  "inferenceCustomHeaders": { "X-Tenant-Id": "acme" }
}
```

The inner braces on `inferenceCustomHeaders` are that key's value, an object mapping a header name to a value. The key itself still sits at the top level beside the other three.